# `it doesn't work in background jobs`

`it doesn't work in background jobs` is one of the reasons that can follow `Code Mode (experimental) isn't available` in Claude Code. Code Mode has Claude write JavaScript that makes several tool calls in one step. To resolve the reason, start the session in the foreground and leave out `--remote-control`. The same text can appear in a teammate's split pane; in that case, use the in-process display mode to run teammates in Code Mode.